Devon sells refurbished bicycles and has a good photo of a touring bike, but the words under it keep coming out flat. His opening sentence wanders, he is unsure which hashtags belong, and he wants to ask people to book a test ride without overpromising.

A skill called `instagram-caption-cta` addresses this. It is part of Instagram Posts Skills - Automations.app, a plugin in the Claude marketplace on claude.com. CTA stands for call to action, the part of a caption that asks the reader to do something. The plugin's listing says the skill drafts or improves Instagram static-feed captions with an effective first line, a readable body, a truthful CTA, appropriate hashtag suggestions and a matched destination. Because it both drafts and improves, Devon could start from nothing or from his weak attempt. In his case the destination to match is the test-ride booking page.